**Why a desktop app on a cloud provider still contacts Anthropic**

Traffic to Anthropic from a device whose inference runs on Amazon Bedrock, Google Cloud's Agent Platform, or Microsoft Foundry is expected under default settings. Crash reports and product analytics go out in small volume so that Anthropic can find problems and improve the app. Update checks and requests for the published model catalog go to Anthropic as well, and Code sessions add a check from Claude Code for every domain it fetches. All of this is the out-of-the-box behavior of Claude Desktop on third-party (3P).